**Is there a single rule I can give my team so we stop breaking Claude's earlier reasoning?**

Yes: treat the transcript as the source of truth, and add whatever the model needs to know later at the tail of the conversation, never writing it into the head. Every append-only fix for preserved thinking on the Claude API follows from that principle.

It works because of how the check operates on supporting models such as Claude Fable 5.2 and Claude Haiku 5.5. Each `thinking` block's `signature` records the top-level `system` prompt, the `tools` and every message before the block, and the API requires a match when the transcript comes back. Rewriting the head breaks that match for later blocks, while a newly appended message leaves the recorded history intact.